**How to start a personal AI policy with the Foundation Building exercise**

The fifth lesson of Claude Academy's AI Fluency for Students course includes an exercise for developing a thoughtful, practical policy for AI use, one that you will actually follow. Its Foundation Building step has an estimated time of 10 minutes.

**Step 1: Go offline.** Think over everything you learned in the course and jot down your initial thoughts.

**Step 2: Explore your values and boundaries.** Work through five topics:

- your core values around learning, integrity and achievement
- your "red lines," meaning the situations where you absolutely will not use AI
- the areas where AI support feels appropriate and beneficial
- how you want other people to perceive your AI use
- the kind of professional you want to become

**Step 3: Take other people's positions into account.** Ask how you would want your classmates to use AI, and what you would think if your professor used it in different ways. Imagine being an employer and ask how you would want employees to use it. Finally, name the uses of AI that would make you uncomfortable if someone else did them.

**What the notes lead to.** The course calls the finished document a personal AI collaboration policy. It encourages you to cover four things in it: when you will engage with AI and when you won't, how you will use AI for learning, what transparency commitments you make, and which strategies will keep your skills sharp.